Midway through November 2026, a team lead asks Noor, an organization admin, how much free scanning credit is left before he adds four more repositories. Noor has been estimating it by adding up each project's costs by hand.

Claude shows the number directly. The launch offer for Claude Security, the vulnerability scanner in beta on Claude Enterprise plans, grants up to $25,000 in promotional credits in each of two consecutive months, through December 31, 2026. Organization admins can see the promotional balance in two places:

- **Organization Settings > Usage** (https://claude.ai/admin-settings/usage), under **Services**
- **Organization Settings > Claude Security**, under **Spend limit**

Noor can open either one and give the team lead the figure. Because unused credits from a month don't carry over, the date her organization's current month ends matters alongside the balance.